How does a viewer's page learn that a colleague has begun presenting? A front-end developer on an architecture firm's design-review app needs to open a large viewing panel at that moment and close it when the presentation ends.

With the Zoom Video SDK for Web, the app listens for the `active-share-change` event on the client. The screen-share guide in the partner-built Zoom plugin, part of Anthropic's knowledge-work-plugins repository, shows two fields in its payload. `state` is `'Active'` when someone has started sharing and `'Inactive'` when sharing has stopped. `userId` identifies the person sharing, and it is the value passed on to the methods that render the share.

```javascript
client.on('active-share-change', async (payload) => {
  const { state, userId } = payload;
  console.log('Share change:', state, 'from user:', userId);
});
```

The developer opens the panel on `'Active'` and closes it on `'Inactive'`.